# Questions and answers about the anthropic-sdk-typescript repository

These answers concern the Anthropic SDK for TypeScript, published as `@anthropic-ai/sdk` and kept on GitHub at anthropics/anthropic-sdk-typescript.

**Where is the documentation, and how can a mistake in it be reported?**
It is at platform.claude.com/docs/en/api/sdks/typescript. The repository's CONTRIBUTING.md asks people to open an issue when they want to suggest a change.

**Can a project use the SDK straight from the repository?**
Yes, in either of two ways: by linking to a cloned copy, or by installing from git. The git install looks like this:

```sh
$ npm install git+ssh://git@github.com:anthropics/anthropic-sdk-typescript.git
```

**How does someone trigger a release by hand?**
They manually run the GitHub action named `Create releases`, defined in `create-releases.yml`, and give it the path of the package to publish. That path might be `.` or `packages/vertex-sdk`, for example.

**Does the manual release need any setup?**
It does. An organization secret or a repository secret has to be set up for it.

**The repository contains `bin/publish-npm`. Can a maintainer run it locally?**
No. CONTRIBUTING.md says not to publish from one's own machine, and it reserves `bin/publish-npm` for the `Create releases` workflow alone.

**What if the maintainer has an `NPM_TOKEN` in their environment?**
The answer stays the same. Having that variable set does not make `bin/publish-npm` available for local publishing.